**Q: I've been comparing Claude marketplace plugins for a while, and I recall that the Voyado Customer Engagement one has a way to pass feedback along to Voyado, and that you don't have to use it. Have I got that right?**

Yes, on both points. The Claude marketplace listing for the Voyado Customer Engagement plugin says that it "Includes an optional tool for sending improvement suggestions to Voyado." The suggestions go to Voyado, and the tool is described as optional. Among the plugin's three listed tools, SuggestImprovementTool has the name that matches this description; the other two are FindDataTool and RunDataTool. The rest of the listing's description concerns working with your own Voyado Customer Engagement data: asking questions, analyzing performance, and building dashboards, summaries and briefs.